A market analyst suspects a competitor is expanding into a new region, and she thinks its hiring would show it. She wants to see what roles the company is advertising, where, and how recently.

The Crustdata plugin for Claude treats job postings as hiring signals and offers two ways to look at them. It searches job listings by company, title, location and posting date, so she can restrict results to the competitor, the region she is watching and recent postings. It can also pull a company's live openings, which shows what that company is advertising at the moment. She asks Claude for either view once the Crustdata plugin has been added from the Claude marketplace.